**Q: Where does the Zoom Plugin for Claude keep its list of SCIM2 endpoints, and can I trust the paths in it?**

The list lives in `partner-built/zoom-plugin/skills/rest-api/references/scim2.md`, inside Anthropic's knowledge-work-plugins repository on GitHub. The Zoom Plugin is a Claude plugin for planning, building and debugging Zoom integrations, and this file is its endpoint inventory for the Zoom SCIM2 API. As for reliability, the file calls itself the authoritative inventory for SCIM2 and says it mirrors the official Zoom API Hub OpenAPI document for that product area. Its HTTP methods and paths are generated from the `paths` object of that OpenAPI document.